A budget example shows what programmatic tool calling changes on the Claude API. Checking compliance for 20 employees the traditional way takes 20 separate model round trips and brings thousands of expense line items into context. When Claude instead writes one script for the code execution container, it performs all 20 lookups, filters the results and returns only the employees who exceeded their limits. The material Claude reasons over shrinks from hundreds of kilobytes to a few lines. The feature requires `code_execution_20260120` or later.